An operations head has waited weeks for developers to build a simple internal tool, and his boss will only consider an AI builder if recognizable companies already use one. Anthropic's Replit case study names some. Teams from Zillow to Duolingo deploy Agent 4, Replit's Claude-powered AI agent for building software, to ship internal tools. Amjad Masad, CEO and co-founder of Replit, described the change in time this way: "What previously required weeks of developer time now happens in a single afternoon." He also gave a customer example: "AllFly rebuilt their entire application in days." When passing these along, the operations head should make clear that both time claims are statements by Replit's CEO.